A freelance community manager, Diego, looks after the online presence of several restaurants. He is browsing the Claude marketplace and wonders whether any of the marketing tools there were made for someone in his role.

The Abency plugin names its audience directly. Its listing says it is "Pensado para agencias y community managers que quieren operar más rápido desde Claude", meaning that it is designed for agencies and community managers who want to operate faster from Claude. Diego's job is one of the two named. The described way of working matches that aim: Abency connects Claude to a marketing agency, and one connection lets the user manage every brand in natural language without opening a dashboard. The tasks it covers include creating and scheduling social media posts, keyword research, querying Google Search Console, and analyzing Google Ads and Meta Ads.